Help-desk tickets arrive at a university after a rollout of Claude Desktop on 3P with Vertex AI: some Google Cloud settings don't take effect until each person approves them. The settings come from a bootstrap server, which returns configuration values to the app.

Five of the Vertex keys involved are marked "consent required": `inferenceVertexBaseUrl`, `inferenceVertexOAuthClientId`, `inferenceVertexWorkforceAudience`, `inferenceVertexWorkforceUserProject` and `inferenceVertexWorkforceOidc`. When a bootstrap server delivers one of them, the value applies only once the user approves it. The exception is a server whose address was set by machine-scoped device management, and the `trustBootstrapDelivery` key overrides the default.

The administrator can therefore set the bootstrap server's address through machine-scoped device management, or put the values in an MDM profile, the local configuration file or the Enterprise Admin Console. Values from those three places need no approval.